**The Claude in Chrome extension as a tool for Claude Code**

The Claude in Chrome extension lets Claude Code control a browser tab and test a UI directly, so it is worth installing when building web UIs. It is one example of a broader tip for the coding phase, which is to add tools. When Claude has tools that help it complete its goals, a lot of the back and forth between the user and Claude is removed.